**Our cleanup job got the 409 about "sessions attached to it that this API cannot delete". I assume it removed part of the project and a few retries will finish the rest?**

Neither assumption holds. When the Compliance API's `DELETE /v1/compliance/apps/projects/{project_id}` returns that 409 for a project in the new projects experience, the failed request deleted nothing at all. It also restored nothing: any sessions removed by an earlier request for the same project remain deleted.

Retrying in a loop makes no progress, since the same response comes back until the cause is gone. Take the project out of automatic retry, get the blocker removed (for instance, a thread still connected to the owner's computer), and only then resend the delete.